**The safety classifier exception to Help Improve Claude**

"Help Improve Claude" is the toggle that governs model training on data from consumer Claude plans such as Free, Pro and Max, but turning it off does not rule out every use of a conversation. When Anthropic's safety classifiers flag a conversation, Anthropic may still use it for four purposes: to improve its internal trust and safety models, to detect harmful content, to enforce its policies, or to advance its safety research.